An engineer on a chatbot team wants to swap in a new language model but has no agreed way to tell whether it is better than what is live. She wonders what a company handling real support traffic measures before it ships a change.

Intercom, which powers its AI support agent Fin with Claude, described its method in Anthropic's case study on the company. Pedro Tabacof, Staff Machine Learning Scientist at Intercom, said: "Our testing process is exhaustive. Every change, from minor tweaks to major updates, is rigorously tested against our production baseline."

Intercom's evaluation examines four things: answer accuracy, resolution rates, customer satisfaction and response quality. The case study ranks one requirement as most important, which is that each model must prove it can deliver consistent, high-quality responses at scale.